Context editing (beta `context-management-2025-06-27` on the Claude API) targets two kinds of content in a long-running agent's transcript: stale tool results and thinking blocks. As turns accumulate, it clears them out. The feature fits cases where earlier tool outputs have stopped being relevant and the goal is a lean transcript whose conversation structure stays intact. Cleared content is removed, with no summary in its place.